Setting `multiagent` on an agent in Claude Managed Agents (beta) enables multiagent orchestration. The agent can then hand work to other agents, either as subagents or in dynamic workflows, and it can optionally consult an advisor model. The field is optional and is spelled `Multiagent` in the C# and Go SDKs. One default needs attention: with the `multiagent_20261001` type, dynamic workflows are on unless you disable them.